A language learning app generated flashcards in bulk and found that some words had no card. Its Java importer looked only at successful answers and skipped everything else silently.

Each request in a Message Batches API batch, where Messages API requests are processed asynchronously, has its own outcome. In the Java SDK, `result()` on a `MessageBatchIndividualResponse` offers four accessors, each handled with `ifPresent`: `succeeded()`, `errored()`, `canceled()` and `expired()`.

```java
String id = response.customId();
response.result().succeeded().ifPresent(ok -> System.out.println(id + ": ok"));
response.result().errored().ifPresent(failed ->
    System.out.println(id + ": " + failed.error().error()));
response.result().canceled().ifPresent(canceled -> System.out.println(id + ": canceled"));
response.result().expired().ifPresent(expired -> System.out.println(id + ": expired - resubmit"));
```

`response` is one item streamed from `resultsStreaming(batch.id())`. Covering all four cases accounts for every returned word, and an expired request has to be resubmitted to get its card.